Developers who need to connect a github.com account for Claude Code cloud sessions can't do so right after their Claude Enterprise organization applies the unified HIPAA configuration, because the built-in GitHub integration is off. The organization should first weigh one limit against its network policy: data leaving cloud sessions through GitHub isn't covered by the BAA with Anthropic. If it still wants the connection, the fix is to re-enable GitHub at **Organization settings > Connectors** (https://claude.ai/admin-settings/connectors) and accept the notice.